A language-tutoring startup is moving its chat backend from the Claude API to access through a Google Cloud project. The lead developer has budgeted two weeks for rewriting the stream parser, the request builder and the response handling.

Most of that work isn't needed. On Claude Models on Google Cloud (Anthropic managed), the `anthropic-version` and `anthropic-beta` headers, the request body, streaming and the response are all the same as on the Claude API. The code that streams tutor replies to students can keep its current form. What changes is the base URL, the authentication header and where the workspace ID goes.

Request size is the one exception to check. Messages and Token Counting requests have a lower size limit on this offering than on the Claude API, so the team should compare its largest requests, such as long lesson histories, against that lower limit before switching.